**Q: Another team is about to deploy new tools to an MCP server that our Claude Opus 5.6 agent reaches through the MCP connector. Could that hit our conversations in progress?**

It could, unless the tool list is pinned. Claude Opus 5.6 requests go through a prefix check: when a thinking block is sent back, the Claude API confirms that the system prompt, tools, and messages before it haven't changed. If you use the MCP connector without a pinned list, a change to the server's tools can fail this check, even though your own code edited nothing. By default, a failed check returns a "bound to a different conversation" 400 error. Pin your MCP tool lists, a feature that is in beta, before that deployment.